A developer building a control-room display wants meeting participants' video arranged in her own window design on Windows. Before writing code, she wants to know what she is taking on.

The zoom-meeting-sdk-windows skill, in the Zoom plugin of Anthropic's knowledge-work-plugins repository, makes three points about a custom UI with the Zoom Meeting SDK for Windows.

First, there are 13 required virtual interface methods, listed in `references/interface-methods.md`. Second, SDK rendering involves child HWNDs (Windows window handles) and D3D (Direct3D), as explained in `concepts/custom-ui-architecture.md`. Third, she chooses between an SDK-rendered approach and a self-rendered one that uses raw data, and `concepts/custom-ui-vs-raw-data.md` compares the two.

The skill also links to `examples/custom-ui-video-rendering.md`, which it describes as complete working code for custom UI video rendering.